*From a product manager:* A contact I barely know sent me an Agent Skill that would save my team hours. What's the worst that could happen if we add it today?

**Answer:** If the Skill is malicious, it can direct Claude to run arbitrary code, access sensitive files, or transmit data externally. For that reason, a Skill from an untrusted source should never be deployed until it has had a full audit.

Handle it the way you would handle installing software on a production system, with the same rigor. Send it to your reviewers first so they can read all of its files, run any scripts in a sandbox, and complete the rest of the enterprise review checklist before your team uses it.